**Q: I want Claude Cowork to work on a folder on my laptop, but on claude.ai the picker only says "Project". Where do I choose a folder?**

Local folders require Claude Desktop. On claude.ai, that picker reads **Project** and lists your projects, which is why you see no folder there. On accounts where Chat and Cowork are separate options, open Claude Desktop and do this:

1. Select **Cowork** in the message box.
2. Click **Project or folder** below the message box.
3. Pick a folder from the list, or click **Add folder** at the end of the menu to browse for one.

Be aware that Claude can ask to permanently delete files there. Clicking **Allow** covers the whole folder for the rest of the session, and deleted files can't be restored.